**Q: I'm new to this and have been asked to build our letter templates for the Prior Authorization Review skill. What are the steps, and can I write them in Markdown?**

Markdown works. The Prior Authorization Review skill, a Claude Code skill in anthropics/healthcare, accepts plain text (`.txt`), Markdown (`.md`) or any other text-based format for notification letter templates. Building one takes four steps:

1. Create a new template file.
2. Customize the letterhead, formatting and content.
3. Insert the supported placeholders, which are bracketed names such as `[MEMBER_NAME]` that the skill replaces automatically.
4. Save the file under a descriptive name, such as `medicare_approval_letter.txt`.

The name matters because the skill finds templates by decision type keywords in the file name, such as "approval", "denial" or "pend".